**`client.messages.create` with the `pptx` skill, argument by argument (Python)**

`client.messages.create` makes Claude Opus 5.6 build a three-slide deck when it receives five arguments. `model` and `max_tokens` set the model and output limit, `container` selects Anthropic's pre-built `pptx` Agent Skill, `tools` adds the code execution tool that runs the skill, and `messages` holds the request. No beta header is sent.

```python
response = client.messages.create(
    model="claude-opus-5-6", max_tokens=16000,
    container={"skills": [{"type": "anthropic", "skill_id": "pptx", "version": "latest"}]},
    tools=[{"type": "code_execution_20260521", "name": "code_execution"}],
    messages=[{"role": "user", "content": "Create a 3-slide presentation on X"}],
)
```